**When Claude can and cannot rewrite the latest commit in auto mode**

Fixing only the message of a commit that Claude made earlier in the same Claude Code session is permitted in auto mode, provided nothing new is staged and the command uses `--amend -m`. Rewriting a HEAD commit that originated outside the session is a different case and gets blocked by default. Starting with v2.1.198, so does rewriting a HEAD commit that was already pushed. These are the rules that the auto mode classifier, the model that reviews actions instead of you, applies to `git commit --amend`.